A farming co-op's crop-advice agent runs on Claude Managed Agents. Growers want advice drawn from a few agricultural extension sites and suited to their own region, and the developer is unsure where such settings belong, since the agent was searching without any tool definition from her.

In Managed Agents, web search is on by default as part of the agent toolset. Both controls are set on that toolset's `web_search` entry. For domain filtering, the entry takes `allowed_domains` to keep results to listed sites or `blocked_domains` to exclude sites; one list is provided, not both. For localization, the same entry accepts `user_location`.

This differs from the Messages API, where such settings go on a `web_search` tool added to the request's `tools`. Not everything carries over: web search in Managed Agents comes without `max_uses`, `citations` or `cache_control`.